An online furniture shop rewrites thousands of product descriptions overnight as bulk jobs. The nightly script should submit jobs and stop a bad run, and a separate cleanup script should find old jobs and remove them.

Claude Platform on AWS lets the shop split these duties, because each batch operation has its own IAM action under the `aws-external-anthropic` prefix:

| Route | IAM action |
| --- | --- |
| `POST /v1/messages/batches` | `CreateBatchInference` |
| `GET /v1/messages/batches` | `ListBatchInferences` |
| `POST /v1/messages/batches/{id}/cancel` | `CancelBatchInference` |
| `DELETE /v1/messages/batches/{id}` | `DeleteBatchInference` |

The nightly role gets `CreateBatchInference` and `CancelBatchInference`. The cleanup role gets `ListBatchInferences` and `DeleteBatchInference`. The list action is spelled in the plural, while the other three are singular. In CloudTrail, all four count as Data events, meaning high-volume, data-plane operations.